**Credential required by each non-default `inference.provider` value**

Each value of `inference.provider` other than `anthropic` changes how a self-hosted Claude Managed Agents server authenticates its model calls.

| Value | Service called | Credential |
| --- | --- | --- |
| `bedrock` | Amazon Bedrock | Your AWS credential |
| `vertex` | Claude Models on Google Cloud (Google managed) | Google Application Default Credentials |
| `foundry` | Microsoft Foundry | A Foundry API key, or Microsoft Entra ID |
| `gateway` | A model gateway that you run | A key or token that your gateway accepts |